A human resources director at a hotel group has to decide whether a front-desk supervisor will be disciplined. She asks the company's employment lawyer for a short document stating what was found and what is recommended.

The lawyer can request an HR summary from the internal-investigation skill in the employment-legal plugin of Anthropic's claude-for-legal repository, using `/employment-legal:investigation-summary`. The skill defines this summary for an HR decision on disciplinary action, and it has three parts. First comes a factual account of what happened, with no legal analysis. Next is a finding on each allegation, given as Sustained, Not Sustained or Inconclusive. Last is a recommended action.

The document carries this header: "Confidential — HR Use Only — Do Not Distribute". The skill itself does not make the disciplinary decision; it supports the attorney's findings.